# How to send your first Amazon Bedrock request with the `ant` CLI

`ant` is the official command-line tool for the Claude Platform, and it runs on macOS, Linux or Windows. These steps point it at Amazon Bedrock.

**1. Name a region.** Export `ANTHROPIC_BEDROCK_REGION`, or pass the `--bedrock-region` flag. The CLI then sends its requests to Amazon Bedrock in that region and signs them with your AWS credentials.

```sh
export ANTHROPIC_BEDROCK_REGION=us-east-1
ant beta:bedrock:agents list
```

This step can't be skipped. A machine that already has `AWS_REGION`, `AWS_PROFILE` or `AWS_BEARER_TOKEN_BEDROCK` set is not switched to Bedrock by those variables alone, because AWS machines set them for other tools.

**2. Make AWS credentials available.** The CLI uses whatever the AWS default credential chain finds, including `AWS_PROFILE`, keys in the environment and an IAM role. One variable changes the method: when `AWS_BEARER_TOKEN_BEDROCK` is set, its value is sent as a bearer token and requests are not signed. Unset it if you want signing with AWS credentials.

**3. Send a message.** Commands outside the `beta:bedrock:*` family go to `https://bedrock-runtime.{region}.amazonaws.com`, which serves `ant messages create`. On that endpoint, `--model` expects a Bedrock model ID such as `us.anthropic.claude-sonnet-5-6`.

```sh
ant messages create \
  --max-tokens 1024 \
  --message '{role: user, content: "Hello, Claude"}' \
  --model us.anthropic.claude-sonnet-5-6
```

Structured flags such as `--message` accept relaxed JSON or YAML, which is why the keys in the example have no quotes.